A developer at a small accounting software company is building an assistant that answers questions about client ledgers. His first draft asks the language model to find the figures, do the arithmetic and explain the result in one go. The Kepler team, which built Kepler Finance with Claude, would divide that work. Their best practice "Give Claude the right job," published in Anthropic's April 30, 2026 article, reads: "Retrieval is a job for a query engine. Computation is a job for a formula engine. Ask Claude to interpret, decompose, or reason." The article notes that when AI handles interpretation and computation in the same step, the model generates the numbers and can make mistakes. Kepler instead has Claude invoke deterministic execution environments for operations such as computing a ratio.